**How a copied platform client keeps its state in anthropic-sdk-typescript**

Accessing a resource that a platform doesn't serve throws an error in the Anthropic TypeScript SDK's platform clients, since such a resource is implemented as a throwing getter. These clients, found under `packages/` in anthropics/anthropic-sdk-typescript, also hold state of their own, stored in private fields. That state has to reach any copy of the client, and the method each one overrides to carry it over is `withOptions`.